An agent in Claude Managed Agents may go without a system prompt or a description, yet an update can never strip away its model or its name. A developer can change which model the agent uses, or rename it, by sending a new value to `POST /v1/agents/{id}`, and the new value takes the place of the old. Sending `null` to empty a value works for only half of these four settings. The four are the agent's scalar fields: `system` and `description` are clearable, while `model` and `name` are replace-only.